On a radio station's script desk, a status light should turn amber when Claude Opus 5.6 begins a reply and green when the whole reply is over. The Python developer needs signals about the reply as a whole rather than about each scrap of text.

A Claude API stream has three message-level events:

- `message_start` contains message metadata and fires once, at the beginning.
- `message_delta` brings message-level updates and contains `stop_reason` (why the reply stopped) and usage.
- `message_stop` marks the message as complete and fires once, at the end.

The first and last map directly onto the two colors:

```python
with client.messages.stream(
    model="claude-opus-5-6",
    max_tokens=64000,
    messages=[{"role": "user", "content": "Draft the morning show intro"}]
) as stream:
    for event in stream:
        if event.type == "message_start":
            print("amber")
        elif event.type == "message_stop":
            print("green")
```

Text itself travels in separate `content_block_*` events.